The Slack org ID, which starts with `E`, is the ID of an Enterprise Grid, Slack's group of workspaces under one company. The Claude Tag API (beta, Claude Enterprise organizations only) can store a channel shared with a whole Grid under this ID rather than a workspace's. It's then the channel's `slack.workspace_id` (Java `slack.workspaceId`, PHP `slack.workspaceID`, C# and Go `Slack.WorkspaceID`). To get such channels, pass the org ID to List Slack Channels as `slack_workspace_id` (Java `slackWorkspaceId`, PHP `slackWorkspaceID`, C# and Go `SlackWorkspaceID`).